**Q: In the Claude Tag console there's a table called "Claude's access" on each page. Is that showing my own connectors? And can I add one repo without building a whole bundle?**

Your personal connectors aren't in it. The table lists what belongs to Claude Tag, Claude working in Slack channels on Team and Enterprise plans. For the scope whose page you're viewing (the organization root, a workspace or a channel), it shows every connection, plugin, skill, repository and bundle that reaches that scope. Connections are displayed as connectors, and the Inheritance column tells you where each item comes from. A bundle packages items such as connections and repositories together, but you don't need one for a single repository: `Add` on the table gives the scope one item directly.